Following the advice in an error message, the developer of a genealogy research helper on Claude Fable 5.2 adds a setting to discard stale thinking. The original 400 gives way to another, ending `block_binding: Extra inputs are not permitted`.

The setting is `thinking.block_binding.prefix_mismatch_behavior`. It decides what happens to a thinking block that fails the history-editing check, meaning the system prompt, tool list or an earlier message changed since the block was produced. With `"error"` the request fails. Resending with `"drop_block"` gets past the "bound to a different conversation" 400.

The field is a beta feature, and the Claude API rejects it unless the header is sent too:

```
anthropic-beta: thinking-binding-controls-2026-08-01

thinking.block_binding.prefix_mismatch_behavior: "drop_block"
```

This beta is available on the Claude API, Claude Platform on AWS, Bedrock and Vertex; Foundry is unconfirmed. A tampered signature stays a 400 under either value, and the harness still needs to stop editing history.